A `connected` result from `GET /v1/user_profiles/{id}` has a limit: it shows that a connection between the customer's profile and your app is active, but it doesn't promise that a request bills the customer. In Claude Platform OAuth linked billing (beta), a status check therefore can't replace error handling. On every request that bills a customer, handle the `403` codes and the two `402` billing errors.